On a Mac, a shell command that Claude Code runs with Bash sandboxing on may fail to connect to a server listening on localhost. One setting resolves it, and the tradeoff is that sandboxed commands can then use all localhost ports. Linux and WSL2 follow a different fix, based on excluding the command from the sandbox. For macOS, give the value `true` to `sandbox.network.allowLocalBinding`.